**Q: We've built a few Claude Code subagents that other teams keep asking for, and one of them really needs to reach systems outside the repo. Which features should I look at?**

Two separate features cover those needs. For sharing, use plugins: distributing subagents with plugins is how you share them across teams or projects. Teammates on the same project can also get project subagents when you check them into version control.

For outside systems, use MCP servers. They give subagents, the specialized assistants that each run in their own context window, access to external tools and data. When deciding what a subagent can use, grant only the permissions it needs, which helps both security and focus.